**Undoing after the agent has finished**

Sam is prototyping a code-review helper in TypeScript with the Claude Agent SDK. It reads the whole response, shows the reviewer the edits, and on rejection calls `rewindFiles()` on the same query object. The call throws "ProcessTransport is not ready for writing".

File checkpointing restores files to a checkpoint, identified by a user message's UUID. Once iteration through the response finishes, the connection to the CLI process closes, so a later `rewindFiles()` (Python: `rewind_files()`) hits this error. Rewinding after the stream completes requires resuming the session. Sam resumes with an empty prompt, which opens the connection, and rewinds on the new query:

```typescript
const rewindQuery = query({
  prompt: "",
  options: { enableFileCheckpointing: true, resume: sessionId }
});

for await (const msg of rewindQuery) {
  await rewindQuery.rewindFiles(checkpointId);
  break;
}
```

He captures `sessionId` and `checkpointId` during the first loop.